**How does Python code receive Managed Agents events as they happen?**

Agent messages, tool calls and status changes in a Claude Managed Agents session reach a client over SSE (server-sent events). With the `anthropic` Python package, a `with ... as stream:` block holds the connection and `for event in stream:` walks through what arrives. The call that opens it is `client.beta.sessions.events.stream`, given the ID of the session to follow.

```python
import anthropic

client = anthropic.Anthropic()

with client.beta.sessions.events.stream(
    session_id=session.id,
) as stream:
    for event in stream:
        if event.type == "session.status_terminated":
            break
```

Only events that occur after the stream opens are delivered on it.